**Q: On Amazon Bedrock, what is a fallback credit token tied to? There's no workspace there. Also, where else can I use it?**

On Amazon Bedrock, including bedrock-runtime, the token is bound to your caller identity, because Bedrock has no workspaces. Claude Models on Google Cloud (Google managed) works the same way, for the same reason.

Fallback credit lets you retry a refused request on another model without paying to cache the conversation twice, and the token is what the retry redeems. The feature is in beta on every platform that offers it:

- Claude API
- Amazon Bedrock
- Amazon Bedrock (bedrock-runtime)
- Claude Platform on AWS
- Claude Models on Google Cloud (Anthropic managed)
- Claude Models on Google Cloud (Google managed)
- Microsoft Foundry

The beta header is `fallback-credit-2026-07-01`.